**Q: Added a dev to our new `team-platform-and-data` group in Okta so he can bill either team through Claude apps gateway. Gateway still treats him like before. Why?**

Creating an IdP group for the pair of teams and adding the developer to it is the right first step, but Claude apps gateway doesn't notice the new membership for someone who is already signed in. It learns about the group at his next sign-in or token refresh. Either have him run `/login` again in Claude Code, or wait for the next silent refresh. After that, the gateway sees `team-platform-and-data` and can match the policy you wrote for that group under `managed.policies` in `gateway.yaml`. Also check that the pair's policy is listed above the single-team policies.